In the `vendor-ai-review` skill of Anthropic's claude-for-legal repository, the last step of the flow-down test assigns a severity to the gap. Flow-down refers to contract language that binds a vendor's own model providers and subprocessors to the commitments the vendor made. The skill rates a gap 🔴 if the term is training-on-data or liability and there is no flow-down. It rates a gap 🟡 if the term is less sensitive or there is partial flow-down.